`betas`, set at the provider level of the Anthropic Terraform provider, is an optional list of strings. The provider sends its values in the `anthropic-beta` header for every resource and data source that has a `betas` attribute. These values are sent in addition to whatever that resource's or data source's own `betas` attribute contains.